**Check the apartment before sending the plumber**

A repair app that dispatches workers should confirm that the tenant who wrote in lives in the unit shown on the ticket. The check is needed because a ticket written by a model such as Claude Opus 5 can be complete, with `stop_reason` equal to `end_turn`, and still get a detail like the apartment number wrong. Verifying important values stays the app's job even when it uses structured outputs, the Claude API feature that sends a JSON schema with the request.